Edits to an IP allowlist (beta) can be audited afterward, which matters when a Claude Platform or Claude Enterprise organization lets admins or owners reach the allowlist settings from any address, since a compromised session could then update the list remotely. The record exists for organizations that have set up the Compliance API. Look for allowlist changes in that API's Activity Feed.